# How to handle the result of `readFile()` in the TypeScript Agent SDK

The TypeScript Agent SDK's `readFile()` resolves with either `null` or an object of this type:

```typescript
type SDKControlReadFileResponse = {
  contents: string;
  absPath: string;
  truncated?: boolean;
  encoding?: 'base64';
  lossy?: boolean;
};
```

**Step 1: Check for `null`.** The method reaches fewer files than Claude Code's Read tool. It serves regular files inside one of the session's working directories, such as `cwd` and `additionalDirectories`, plus a few of Claude Code's own files for the session, such as tool results. Any other request resolves with `null`. Permission rules narrow this set without widening it: `Read` deny and ask rules still block a matching path, and a broad `Read` allow rule doesn't make the rest of the filesystem available to `readFile()`.

**Step 2: Interpret `contents` by its encoding.** It holds the file's text unless you requested `encoding: 'base64'`. In that case it holds base64 data, and the response's own `encoding` field is set to `'base64'`.

**Step 3: Look at `lossy`.** A value of `true` tells you that some of the bytes read weren't valid UTF-8. Read the file a second time with `encoding: 'base64'`. This field requires Claude Code v2.1.317 or later.

**Step 4: Look at `truncated`.** When the file is longer than the `maxBytes` cap, `contents` is cut at that limit and `truncated` is set. Treat what you received as the beginning of the file rather than all of it.

**Step 5: Use `absPath` to report the location.** It is the resolved absolute path of the file that was read.